Who changed what on an issue, and when, is answered in the Canopy app's specification by records holding the user, the action, a timestamp and, optionally, the field with its previous value (`fromValue`) and new value (`toValue`). That entity is the activity log. Reusable searches are a separate entity called filters: each keeps a JQL-like query string, may be shared with all users or flagged as a favorite, and is global when its `projectId` is null. Anthropic's archived repository riv2025-long-horizon-coding-agent-demo defines both in prompts/canopy/BUILD_PLAN.md.